A ski resort's assistant, written in TypeScript, uses its temperature and precipitation functions in nearly every conversation. Its developer, Ines, wants Claude to have their complete argument definitions from the start instead of fetching them when needed.

In the Claude Agent SDK, tool search is on by default and defers custom tools on SDK MCP servers: Claude sees the names in a compact list and loads each full schema on demand. The TypeScript SDK lets her override that with `alwaysLoad: true`, which keeps a tool's full schema in the initial prompt. It can go in two places: the `extras` argument of `tool()`, or the options of `createSdkMcpServer()`.

Her two tools, defined with `tool()`, share one server, so she uses the server options:

```typescript
const weatherServer = createSdkMcpServer({
  name: "weather",
  version: "1.0.0",
  tools: [getTemperature, getPrecipitationChance],
  alwaysLoad: true
});
```

For one particular tool, she would pass the setting in that tool's `extras` argument.